**Q: Claude Enterprise admin here. Where are the security controls for Claude in the Office apps?**

Open Organization settings > Security posture. That is the path Anthropic gives Claude Enterprise admins for viewing the Claude for Microsoft 365 controls, which apply to Claude in Excel, Word, PowerPoint, and Outlook. Anthropic announced on December 16, 2026 that the Claude Enterprise security center shows these controls. The security center is the tool that lets you review them alongside your organization's other Claude settings and compares your Claude settings with Anthropic's recommended configuration.